A Bundle Domain, in the Claude API's beta organization endpoints for Claude Tag, is a network rule of a Bundle. The rule either allows or blocks requests, and it applies in the sessions that can use that Bundle. The API represents it as a `BetaClaudeTagBundleDomain` object, which the Get Bundle Domain endpoint returns for one rule at a time.